Rafael, a backend developer, wants Claude Code to reach his PostgreSQL database through a plugin, and he does not want connections left open when work ends.

The README of the plugin-dev plugin describes this case as three requests, each answered by a different skill:

```
1. "What's the structure for a plugin with MCP integration?"
   → plugin-structure skill provides layout

2. "How do I configure an stdio MCP server for PostgreSQL?"
   → mcp-integration skill shows configuration

3. "Add a Stop hook to ensure connections close properly"
   → hook-development skill provides pattern
```

MCP is the Model Context Protocol, and stdio is one of the three server configurations that mcp-integration has examples for. Stop is one of the hook events that hook-development covers. Rafael gets the layout first, then the server configuration, then the cleanup pattern. The skills load automatically when he asks relevant questions.